**`javascript:` as a `navigate` target**

A `javascript:` URL handed to `navigate` executes script inside the page that is currently loaded. This applies to the browser toolset, in beta in Anthropic's Python and TypeScript SDKs, where `navigate` is the call Claude uses to open an address. Switching off `javascript_exec` doesn't prevent it, and egress rules on the container have no effect on it. The SDK performs no scheme check, so the driver (your code that operates the browser) has to refuse `javascript:` on its own.